Minimum cacheable prefix values in Claude prompt caching are tied to the model and apply on every platform that offers it. The term means the shortest prefix that gets stored, such as 4096 tokens for Haiku 4.5. Amazon Bedrock comes with an added pointer. Anthropic's docs also send Bedrock users to AWS's prompt caching documentation for three topics: the minimum for each model, the failure behavior, and the names of the usage fields.